The Twelve Data connector for Claude can be started with a free API key, which is available at twelvedata.com. According to its Claude marketplace listing, paid plans unlock three further things: higher rate limits, real-time data and premium datasets. Extended fundamentals and global exchange coverage are named among those premium datasets.